A natural-language-to-SQL tool offers "quick" and "thorough" modes, each tied to a different reasoning allowance on Claude Opus 4.5. For the move to Claude Opus 5.6, the developer plans to pick new settings by comparing the size of those numbers.

The allowances are `budget_tokens` values, which Claude Opus 5.6 rejects with a 400 error. Their replacement is an effort level in `output_config`, which controls how much the model thinks. Don't derive the level from the old number. Measure it instead.

Set the thinking type to `"adaptive"` and begin at `medium`, the default. Run a set of the tool's real questions, then repeat with several of `low`, `high`, `xhigh` and `max`. Compare the queries each level produces and the output tokens it uses, since thinking tokens are billed as output tokens. Assign each mode a level from those results.